The client tool loop on the Claude API begins with a request holding the `tools` array and the user message. A response with `stop_reason: "tool_use"` contains one or more `tool_use` blocks, each asking the application to run a tool. In pseudocode:

```text
send request: tools array + user message
while stop_reason == "tool_use":
    run the tool for every tool_use block
    format the outputs as tool_result blocks
    send request: original messages
                  + assistant's response
                  + user message with the tool_result blocks
```

The loop repeats for as long as `stop_reason` is `"tool_use"`.